Marguerite manages product launches at an accounting software company. Her team has sent in an add-on for Claude users, and she has two worries. She wants to see where it stands in review and what might need fixing, and she does not want it to appear publicly before the announcement planned for next month.

The Claude directory submission portal, used by developers on paid Claude plans, covers both. It shows a submitted plugin's review status, such as "In review", along with recommended changes, so her developers can see what they are advised to alter. Approval and publication are separate steps: once a plugin is approved, the developer decides when to publish it. Marguerite's team can therefore hold an approved plugin and publish it to the Claude directory on the day of their announcement.